# Troubleshooting: a plausible RAG answer was graded incorrect

**Symptom.** In the end-to-end evaluation from the Claude Cookbook's retrieval augmented generation (RAG) guide (July 2, 2024), a reasonable-looking answer fails when a Claude judge compares it with the reference answer.

**What to rule out.** Rephrasing and added detail were not causes of failure in the recorded run, where Claude 3 Haiku answered and Claude 3.5 Sonnet judged. Answers that kept the reference's substance passed. Failures came from contradicting the reference or from missing a critical point.

**Cause 1: a contradiction.**

- The reference said that Claude 3 Haiku was faster, more performant and more intelligent than Claude Instant 1.2, with vision capabilities and more up-to-date training data. The generated answer implied that Claude Instant 1.2 was the faster of these two older models, and it failed despite getting vision right.
- On images, the generated answer claimed that files could be uploaded directly to the Claude API. The July 2024 reference required base64-encoded content blocks within the `messages` array. Correctly listing JPEG, PNG, GIF and WebP did not rescue the answer.

**Cause 2: related material in place of the key point.**

- Asked about producing JSON through tools, the answer discussed schema definition, error handling and testing. The reference wanted a single tool, `tool_choice` set explicitly, and tool names and descriptions written from the model's perspective.
- Asked about prompt engineering versus fine-tuning, the answer cited resource efficiency, cost and speed. The reference's point was that domain-specific context in the prompt adapts a model to a domain without retraining.

**What to check.** Read the judge's explanation for the failed question, then compare the two answers for a conflicting statement and for a reference point that never appears.